**Q: My colleague says brand.ai with Claude only shaves a few months off building brand guidelines, say from two years down to a year and a half. Is that the size of it?**

No, the reported change is much larger. Anthropic's case study on brand.ai, a brand management platform built with Claude, says that brand guideline creation and rollout dropped from 24 months to just days. Your colleague has the starting point right, since 24 months is two years, but the end point is measured in days. The case study reports a second time saving as well: agency onboarding sped up from months to days. It doesn't state an exact number of days for either result.